After a reconnect, the same Claude Managed Agents event can appear both in the listed history and in the buffered live stream, since the stream is opened before the history is read. Handling it once takes three steps in the Claude PHP SDK. Walk `events->list($session->id)->pagingEachItem()` and store every past ID, skip live events whose ID is already stored, and add the ID of each new live event as it arrives. The array holding those IDs is `$seenEventIds`.

```php
// $stream: already opened with streamStream()
$seenEventIds = [];
foreach ($client->beta->sessions->events->list($session->id)->pagingEachItem() as $event) {
    $seenEventIds[$event->id] = true;
}
foreach ($stream as $event) {
    if (isset($seenEventIds[$event->id])) {
        continue;
    }
    $seenEventIds[$event->id] = true;
}
```